After a move to a fresh build agent, the C# tool that writes changelog summaries for a music-notation editor starts failing. The Claude API returns status 401 on every request, though the same code ran fine on the developer's laptop with no key in sight.

A 401 is what the Claude API sends when the Anthropic C# SDK's client has no credential at all. The laptop could work without `ApiKey` or `AuthToken` being set because `AnthropicClient` is able to find a credential from a CLI sign-in or from Workload Identity Federation. The new agent offers none of these.

He can repair it by giving the agent one of those two sources, or by passing a credential himself: a Developer API key in `ApiKey` (`ANTHROPIC_API_KEY`), or an access token in `AuthToken` (`ANTHROPIC_AUTH_TOKEN`). Where several sources are present, the SDK's credential precedence decides which one is used.